Arjun runs a telemetry collector as a sidecar on `localhost`, next to his team's Claude Code sign-in server, and the server won't send anything to it.

The server-side request forgery (SSRF) guard in Claude apps gateway blocks loopback addresses by default. One variable in the gateway's environment relaxes the block:

```
CLAUDE_GATEWAY_ALLOW_LOOPBACK=1
```

Its effect is wider than one collector. The gateway relaxes the loopback block for every operator-configured URL, and it also skips the boot-time warning that checks whether the pod can reach the cloud metadata endpoint.

Allow loopback only when the gateway must reach something there, such as a local-development identity provider or a sidecar OTLP collector on `localhost`. The preferred fix for Arjun is to give the collector its own internal address. The guard allows RFC 1918 private ranges, so that setup works without the variable.